# One request, three SDKs: Claude Opus 4.6 on Amazon Bedrock in Python, TypeScript and Java

This comparison sends "Hello, world" with a 256-token limit to `global.anthropic.claude-opus-4-6-v1` on Amazon Bedrock's `bedrock-runtime` endpoint. Claude Opus 4.6 needs an Anthropic SDK version that predates the `2026-10-21` API version default, because it doesn't support that version on Bedrock.

Python imports `AnthropicBedrock` from the `anthropic` package and uses snake_case arguments:

```python
from anthropic import AnthropicBedrock

client = AnthropicBedrock(
    aws_access_key="<access key>",
    aws_secret_key="<secret key>",
    aws_session_token="<session_token>",
    aws_region="us-west-2",
)
message = client.messages.create(
    model="global.anthropic.claude-opus-4-6-v1",
    max_tokens=256,
    messages=[{"role": "user", "content": "Hello, world"}],
)
```

TypeScript takes the class as the default export of `@anthropic-ai/bedrock-sdk`. Constructor options are camelCase, while `max_tokens` keeps its underscore:

```typescript
import AnthropicBedrock from "@anthropic-ai/bedrock-sdk";

const client = new AnthropicBedrock({
  awsAccessKey: "<access key>",
  awsSecretKey: "<secret key>",
  awsSessionToken: "<session_token>",
  awsRegion: "us-west-2"
});
const message = await client.messages.create({
  model: "global.anthropic.claude-opus-4-6-v1",
  max_tokens: 256,
  messages: [{ role: "user", content: "Hello, world" }]
});
```

Dropping `awsRegion` makes the TypeScript client use `AWS_REGION`, or `us-east-1` if that variable is absent. A region in `~/.aws/config` is ignored by TypeScript, although the Python client would read it.

Java plugs `com.anthropic.bedrock.backends.BedrockBackend` into the OkHttp client builder, and credentials come from the default AWS credential provider chain:

```java
AnthropicClient client = AnthropicOkHttpClient.builder()
    .backend(BedrockBackend.fromEnv())
    .build();
Message message = client.messages().create(
    MessageCreateParams.builder()
        .model("global.anthropic.claude-opus-4-6-v1")
        .maxTokens(256)
        .addUserMessage("Hello, world")
        .build()
);
```